Keeping a formerly no-thinking application working on a model that can't turn thinking off means preparing for more output and a new block type. On Claude Sonnet 5.6, responses can contain thinking blocks, so the parsing code has to handle them. The output limit has to grow by the amount suited to the workload (`max_tokens`, written `maxTokens` in Java and PHP and `MaxTokens` in C# and Go). Effort starts at `low`, and the Messages API request either omits the thinking field or sends `thinking: {"type": "adaptive"}`.